When an Anthropic telemetry destination has been disabled, two questions follow: did a caller turn it off or did the API, and if the API did, what was the cause? The Anthropic Terraform provider answers both in one place. Four nested attributes carry the answer, named `caller`, `invalid_address`, `redirect` and `sustained_failure`. They sit under the read-only attribute `items.state.disabled.reason` in the data source `anthropic_beta_telemetry_destinations`, which returns destinations as a list called `items`.